To talk through what was happening across each of its customers, one team at Epic set up a shared Claude project. That team's job is helping customers make sure patients "get scheduled with the right specialist right out of the gate," work that Epic's Seth Hain called operationalizing access to care. The account comes from Hain, SVP of R&D, who described the project when Jonathan Dahlberg of Anthropic interviewed him at "The Briefing: Enterprise Agents."